**Q: Quick check: impeachment material in deposition-prep isn't limited to prior sworn testimony, is it?**

Right, it's broader. In the deposition-prep skill of Anthropic's claude-for-legal litigation-legal plugin, impeachment material has two components. The first is prior inconsistent statements, which can come from documents, prior testimony or declarations. The second is documents that contradict what you expect the witness to say.

The skill also attaches a condition to this topic. Impeachment is for a witness who is hostile or who contradicts. It is one of five topic groups in Step 3 of the workflow, alongside background, good facts, bad facts and the pivot fact.